**Q: How should my code detect that a workspace can't run Claude Managed Agents sessions because human review is disabled?**

Watch two places. When a workspace with Anthropic Human Review off can't run sessions, creating a session or sending one a message usually returns a 400 error with the code `workspace_human_review_disabled`. Handle that code explicitly.

"Usually" matters, because in some workspaces the request succeeds and the session fails later, when it runs. Checking the response to the create or message request won't catch that case, so your code should also track whether the session itself ran.

If you'd prefer not to deal with either failure, run the sessions in a workspace that has Anthropic Human Review on, which avoids these limits.